A trainer preparing a lunchtime talk for hotel managers needs a plain explanation of the AI systems that vendors say can "do the work," plus a more exact version for the one attendee who will press for detail.

Both can be found in Anthropic's guide "Building Effective AI Agents." For the plain version, the guide suggests thinking of an AI agent as a smart digital assistant that can work independently to solve complex business problems by using tools that connect to a company's real systems. For the exact version, it says that at its core an agent is a sophisticated evolution of large language models that can autonomously direct their own processes and tool usage to accomplish complex tasks. The trainer can point out that the two descriptions share two elements: the agent works on its own, and it acts through tools.